**Does naming a profile at login have side effects? I just want to create an `admin` one and leave it parked.**

It has one: in the Anthropic CLI (`ant`), `ant auth login --profile <name>` also makes that profile the active one. After a privileged login, you have to switch away yourself.

Before logging in, run `ant profile list` and note the active profile, which is marked `*`. Afterwards, run `ant profile activate <profile>` with the marked profile. If none was marked, or the privileged one was, pick another profile from the list.

Only when no other profile exists should you run this, so that the privileged one doesn't stay active:

```sh
env -u ANTHROPIC_BASE_URL ant auth logout --all
```

It removes every profile and credential, including the `admin` profile that you just created.